**Q: Every example I've seen for Claude Managed Agents uses Opus. Is it Opus-only, or can I run Sonnet, Haiku, Fable or Mythos?**

All five families are supported in Claude Managed Agents (beta, header `managed-agents-2026-04-01`). These IDs work in an agent's `model` field:

- **Sonnet:** `claude-sonnet-5-6`, `claude-sonnet-5-5`, `claude-sonnet-5`, `claude-sonnet-4-6`
- **Haiku:** `claude-haiku-5-5`, `claude-haiku-4-5-20251001`
- **Fable:** `claude-fable-5-2`, `claude-fable-5-1`, `claude-fable-5`
- **Mythos:** `claude-mythos-5-2`, `claude-mythos-5-1`, `claude-mythos-5`, `claude-mythos-preview`
- **Opus:** `claude-opus-5-6`, `claude-opus-5-5`, `claude-opus-5`, `claude-opus-4-8`, `claude-opus-4-7`, `claude-opus-4-6`, `claude-opus-4-5-20251101`

Copy the IDs exactly: `claude-haiku-4-5-20251001` and `claude-opus-4-5-20251101` carry date suffixes, and the others do not. Some agent setup works differently on Amazon Bedrock.